**What kind of company is PayPal, in the context of that Claude case study about 12K employees?**

PayPal is the subject of a Claude customer case study on claude.com titled "Scaling AI for over 12K employees." The case study describes PayPal as the operator of one of the world's largest digital payments networks, trusted by hundreds of millions of consumers and merchants. It also notes that PayPal is a globally regulated financial institution, so the technology it builds and ships has to meet a heightened, complex set of compliance requirements.